**`AudioRawData::GetBuffer()` and `GetBufferLen()`**

`GetBuffer()` and `GetBufferLen()` are methods of `AudioRawData`, the object that the Zoom Video SDK for Windows passes to its raw audio callbacks. `GetBuffer()` returns a `char*` that points to the buffer of PCM (uncompressed audio) samples. `GetBufferLen()` returns an `unsigned int` holding the size of that buffer, measured in bytes. Both appear in the method table of the Zoom plugin's raw audio capture guide.

```cpp
char* buffer = data->GetBuffer();
unsigned int length = data->GetBufferLen();
```